A trivia bot serves a community chat server and keys its history cache by channel. Several users hold separate conversations in one channel, and failures on Claude Fable 5.2 show up only during busy hours. The prompt, tools and history code look stable.

Session handling is the place to check. Claude Fable 5.2 has preserved thinking on the Claude API, and each `thinking` block's `signature` records the conversation that produced it: the top-level `system` prompt, the set of `tools` and every message before the block. The API recomputes that record from the incoming request and requires a match. A block from one conversation replayed under another fails the check, so reasoning is dropped (`drop_block`) or the request fails (`error`).

The developer should trace whether shared session keys or multiplexed users let blocks cross between conversations. Here the channel-level key is the suspect, and each conversation should replay only its own blocks.